Money in a TikTok Ads account can fail to pay back in several ways. An ad or ad group may run up cost without any conversions, the cost per result may sit far above its target, or a placement or audience may buy nothing but cheap views. Finding such spend is the job that the Claude marketplace plugin TikTok Ads Skills by PaidSync.ai assigns to its tiktok-wasted-spend skill.